A hobbyist building a home-automation server for the Model Context Protocol (MCP) has a tool that switches off every light and needs no arguments. Seeing nothing to describe, he set the tool's input definition to `null`.

SEP-1613, the MCP proposal created on 2025-10-06, forbids that: the `inputSchema` field, which describes a tool's accepted input, MUST NOT be `null`. The same part of the proposal requires that every embedded schema MUST be valid under its dialect, which is either the one declared in `$schema` or, when none is declared, JSON Schema 2020-12. He swaps `null` for a real schema that accepts only an empty object:

```json
"inputSchema": {
  "type": "object",
  "additionalProperties": false
}
```

Because SEP-1613 is a Final record of the accepted design, later changes appear only in the current MCP specification and its changelog.